A planetarium's Claude-powered astronomy Q&A kiosk is tested on questions that each have a subject, a difficulty, a language, an import batch number and a volunteer's notes. The developer wants results grouped by subject without the clutter.

In the `/claude-api build-eval` layout, a `results.jsonl` row identifies its case with `prompt_id` and the full `prompt` text, then labels it with an ordered `tags` list:

```json
{"prompt_id": "q41", "prompt": "Why does Mars look red?",
 "tags": ["planets", "easy", "english"],
 "meta": {"batch": "B7", "note": "asked often by kids"}}
```

`tags[0]` is the primary grouping key and becomes the section header in the eval table. Later tags render as chips, short labels next to the prompt in the eval and transcript views. Anything not needed to read the result, such as provenance IDs or raw annotator notes, goes in `meta`, which is carried through but never rendered.